You can watch a dynamic workflow run's individual workers in Claude Managed Agents (beta), but you can't steer them directly. Each one can be listed, read and streamed like any child thread, while input and interrupts addressed to its ID aren't available. The route to stopping them is a request to the agent to stop the whole run. The server creates these workers when the workflow calls for them, as session threads whose `type` is the ordinary `session_thread`.